Giving a self-hosted Claude Managed Agents server more CPU and memory on Kubernetes takes two entries in the server values file. You need them when dynamic workflow runs (beta), in which an agent's script launches many agents, frequently near the 128 simultaneous workflow agents a server runs with the default `scheduler.max_concurrent_turns`. Each server should then have 4 vCPUs and 8 GiB, or 9 GiB with the Files API. The CPU entry is `requests.cpu` and the memory entry is `limits.memory`, both placed under `server.resources`.